An OpenTelemetry collector set in the Enterprise Admin Console receives telemetry about the sessions of signed-in Claude Code developers. The data includes the computer user name and usage figures such as token counts. With End-user attribution on, it adds the sign-in name or email. If the organization collects computer names, it adds the computer's name and ID. If the organization captures content, it adds prompts, Claude's responses, and tool inputs and outputs. A developer runs `/status` in Claude Code and reads the Telemetry row to see the destination and what is included.